# Timeline of a `drive.py` session in the computer-use-demo

Anthropic's claude-quickstarts repository has a `verify` skill for its computer-use-demo that checks changes through a Playwright script, `drive.py`. A session proceeds in this order.

**Before launch.** The container must be serving Streamlit, which the skill confirms with `until curl -sf localhost:18501/_stcore/health >/dev/null; do sleep 1; done`. Playwright is installed in any venv with `pip install playwright && python -m playwright install chromium`.

**Start.** The script reads `<port> <model|-> <tool_version|-> <prompt> <outdir> [wait_secs]`. Leaving out the last argument gives a 180-second wait.

**Sidebar setup.** The model is entered and the tool version clicked, unless either argument is `-`, which keeps the default. If `THINKING` is set to `Off`, `Adaptive` or `Extended`, that radio button is clicked. With `TOKEN_EFFICIENT=1`, the "Enable token-efficient tools beta" checkbox is ticked. The skill's sample run uses `THINKING=Adaptive`, port 18501, `claude-sonnet-5`, `computer_toolset_20260801` and 240 seconds.

**Prompt.** The text goes into the chat box and is submitted.

**Waiting.** Streamlit displays a status widget, `[data-testid='stStatusWidget']`, for as long as the script and its sampling loop are running. Polling stops when the widget has disappeared, two or more chat messages are present and a recheck four seconds later still finds no widget. If that never happens, the deadline ends the wait.

**Capture.** The chat transcript is written out, followed by each HTTP exchange with its request headers, request JSON and response JSON. The values of `authorization` and `x-api-key` are replaced with `[REDACTED]`, and the browser closes.